**Can two Claude Code sessions work off the same task checklist?**

Yes. The task list is the to-do checklist Claude builds to plan multi-step work, and you can share one across sessions through the `CLAUDE_CODE_TASK_LIST_ID` environment variable. Its value names a directory inside `~/.claude/tasks/`, and Claude Code uses that named directory for the list.

Launch each session that should share the list with the same name:

```
CLAUDE_CODE_TASK_LIST_ID=my-project claude
```

Here `my-project` is the name you pick. Remember that the list fills only in sessions that have the task-tracking tools. Where a session lacks them by default, also set `CLAUDE_CODE_ENABLE_TODO_TOOLS=1` at startup.